**Q: Claude Desktop via AWS: all-or-nothing rollout, or can we give developers Claude Code without turning on everything for everyone?**

It isn't all-or-nothing. In the Claude Desktop beta for AWS, Google Cloud, and Microsoft Foundry, announced June 22, 2026, the app contains three surfaces, meaning three ways of working with Claude: chat, Claude Cowork, and Claude Code. Each of these has its own policy key. Because the keys are separate, your organization decides who gets which surface. Giving developers Claude Code while making a different choice about chat or Cowork is the kind of decision those per-surface keys leave to you.